Amazon Bedrock and Claude Platform on AWS are listed as separate platforms for running Claude agent sessions, next to Claude Models on Google Cloud (Anthropic managed) and the Claude API itself. On each of the four, the feature is in beta. That feature is Claude Managed Agents, and the beta header that identifies it is:

```text
managed-agents-2026-04-01
```